Session event stream is the name of the Claude Managed Agents (beta) channel for sending events, streaming responses, and interrupting or redirecting a session while it runs. Events such as `agent.tool_use` and `session.status_idle` arrive from the session. In the other direction, the Python SDK sends events such as a tool confirmation:

```python
client.beta.sessions.events.send(
    "sesn_011CZkZAtmR3yMPDzynEDxu7",
    events=[
        {
            "type": "user.tool_confirmation",
            "tool_use_id": "sevt_011CZkZbMpR8aS3Wtv5Yq2Ln",
            "result": "allow",
        },
    ],
)
```